Two timers run inside a greenhouse-monitoring product built on Claude Managed Agents, Anthropic's managed agent harness (beta header `managed-agents-2026-04-01`). One asks every minute whether an agent's run has changed state. The other renews the OAuth login that the agent uses for a sensor vendor's MCP server.

The May 6, 2026 release addressed both chores. It added webhooks for Claude Managed Agents, so the product can subscribe and be notified instead of polling. The webhook event types include session lifecycle events and vault lifecycle events; a session is a run of an agent, and a vault holds credentials that agents authenticate with.

That release also added background refresh of vault credentials. Support was announced for credentials of the `mcp_oauth` type, so storing the vendor login in a vault as an `mcp_oauth` credential is what replaces the second timer.